**Being a member of our org should be enough to get someone's step-up and device events logged in the Compliance API, right?**

Membership alone does not do it. Events like `step_up_authentication_succeeded` and `trusted_device_revoked` are account-level activities, tied to the member's account instead of an organization. The Activity Feed records them only when the member's email address is on a domain that your parent organization has verified.

A member on a domain you cannot verify, `gmail.com` for example, gets no account-level activities recorded. An organization without a parent organization does not receive them at all. Verifying more domains extends coverage, but if the parent requires SSO, each newly verified domain requires it too, and people missing from your identity provider cannot sign in.